During a code review of a service pinned to TypeScript Agent SDK 0.2.x, Lukas flags a conversation with Claude that is opened but never visibly closed. The author replies that the cleanup is already handled.

Both can be checked against how the V2 session API worked. A V2 session could be closed in two ways. Declaring it with `await using`, which requires TypeScript 5.2+, closed it automatically when the block exited:

```typescript
await using session = unstable_v2_createSession({
  model: "claude-opus-4-7"
});
```

The manual route was an explicit call:

```typescript
const session = unstable_v2_createSession({
  model: "claude-opus-4-7"
});
// send and stream here
session.close();
```

If the reviewed code uses `await using`, the author is right. Either form belongs to an unsupported API, since TypeScript Agent SDK 0.3.142 removed `unstable_v2_createSession` and `query()` is the migration path.